**How to switch New Look on or off in the Claude Code extension for VS Code**

New Look is a redesigned chat panel and sessions list for the Claude Code extension in VS Code. One setting controls it. The setting is labeled New Look, and its identifier is `claudeCode.newLook`.

**Before you start**

Confirm that your copy of the extension is version 2.1.333 or later, because those are the versions in which New Look works.

Consider also whether you need to do anything at all. If the first version of the extension that you installed was 2.1.339 or later, and you installed it in desktop VS Code, New Look is on by default. In that case the steps for enabling it are unnecessary unless you have since turned it off.

**To turn New Look on**

1. Open VS Code settings.
2. Go to the User tab.
3. Find New Look (`claudeCode.newLook`) and check it.
4. Reload the window.

The reload is part of the procedure, so complete it after checking the box.

**To turn New Look off**

Return to that same New Look setting, `claudeCode.newLook`, which also serves as the off switch. Someone whose first install was version 2.1.339 or later in desktop VS Code, and who therefore received the redesign by default, uses this setting to disable it.